**Q: We submit Message Batches on behalf of our clients. Can we set one client's profile for the whole batch and then override it on a few individual requests?**

You can set it for the whole batch, but you can't override it per request. The optional `anthropic-user-profile-id` header on `POST /v1/messages/batches` carries the user profile ID that the batch's requests are attributed to. It is intended for your situation, where you act on behalf of a party other than your own organization.

The header applies to every request in the batch. If an individual request has a `user_profile_id` body field that conflicts with the header, that request is errored. When you send the header, check that no request in the batch names a different `user_profile_id`.